A cost report becomes a to-do list instead of an FYI when each flagged item has someone responsible for it. Two things get that result in Claude Cowork's cloud cost anomaly workflow. The files you provide include ownership information, such as a mapping of tags to teams. The prompt then asks Claude to name the likely cause and the owning team for each anomaly it finds.